**`Unknown named parameter $betas` in PHP Models calls**

The message `Error: Unknown named parameter $betas` appears when PHP code hands `betas` to a non-beta Models method in the Claude PHP SDK for API version `2026-10-21`. The fix is the beta namespace:

```php
$page = $client->beta->models->list(betas: [$beta]);
```

Positional calls are affected in another way. With that parameter gone, `workspaceID` moves up one slot and so does `requestOptions`. The two methods concerned are `$client->models->retrieve()` and `$client->models->list()`.